**Imported plugins, skills, and scheduled tasks in Claude Desktop on third-party (3P)**

Plugins, skills, and scheduled tasks that come from an export file, the zip file a user makes on an old device, arrive on the new device turned off. This holds even for the ones that were on before the export. The last screen of the import names those that were on, so the user knows what to turn back on. A scheduled task needs one step first: turn it off on the old device before turning it on at the new one, or it runs on both devices.